`DlpWebhookDisallowedAddressError` concerns the host as written in the endpoint URL of your AI security server. Claude Enterprise Inference hooks report it when that host is a private or internal IP address, an IPv6 address, or `localhost`. It counts toward the circuit breaker, which stops enforcement after sustained failures, except in shadow mode, where denies block nothing and no error counts. A hostname that only resolves to such an address is handled differently: it shows as `DlpWebhookTransportError`, which doesn't count.